**A billing dashboard with an empty column**

An ad-copy agency resends refused claude-sonnet-5-5 requests to a second model and wants a dashboard column showing how each resend was settled. Refusals do include a credit token, but the logs hold no result for the second call. Both calls use the beta `server-side-fallback-2026-06-01`.

The choice of beta explains the gap. In Claude Platform's fallback credit feature (beta), four betas make a refusal return the token fields, `stop_details.fallback_credit_token` and `fallback_has_prefill_claim`. They are `fallback-credit-2026-07-01`, `fallback-credit-2026-06-01`, `server-side-fallback-2026-07-01` and `server-side-fallback-2026-06-01`. Only `fallback-credit-2026-07-01` also enables the object form and the outcome, which is the `usage.fallback_credit` object.

The agency can send `fallback-credit-2026-07-01` on both calls and fill the column from `usage.fallback_credit` in the retry's response.